**The application sees a summary, Claude sees the whole note**

Before calling a tool, models such as `claude-sonnet-5-6` and `claude-fable-5-1` can write a note that the application receives only in summarized form. One or two sentences is the usual size, but relying on a particular length is unsafe. The complete note reaches Claude again once the `thinking` block is returned in a later Claude API request. Blocks that work this way are progress updates, a beta feature.